Model support for permission policies in Claude Managed Agents (beta) spans twenty model IDs. The Fable models are claude-fable-5-2, claude-fable-5-1 and claude-fable-5. The Mythos models are claude-mythos-5-2, claude-mythos-5-1, claude-mythos-5 and claude-mythos-preview. Opus contributes claude-opus-5-6, claude-opus-5-5, claude-opus-5, claude-opus-4-8, claude-opus-4-7, claude-opus-4-6 and claude-opus-4-5-20251101. Sonnet contributes claude-sonnet-5-6, claude-sonnet-5-5, claude-sonnet-5 and claude-sonnet-4-6. Haiku adds claude-haiku-5-5 and claude-haiku-4-5-20251001.